When Kwame took over IT at a literacy nonprofit, nobody could tell him who was able to change the organization's Claude settings. On Claude Team and Enterprise plans, Organization settings > Members answers that: it shows who holds each role.

The role to look for is Owner, which changes organization settings such as connectors and memory. The single Primary Owner can do everything an Owner can, plus an organization-wide data export. An Admin invites and removes people but can't change those settings.

Anthropic's guidance for nonprofits is to keep Owners to one or two named people and to make one of them the policy owner, the person named as responsible for the AI use policy. Kwame checks the list against that limit. On an Enterprise plan, he could also add custom roles.